"Tool use with Claude" is a module of the Claude Academy course "Building with the Claude API". Following an introduction and a project overview, its lessons cover tool functions, tool schemas, handling message blocks, sending tool results, multi-turn conversations with tools, implementing multiple turns, using multiple tools, fine grained tool calling, the text edit tool and the web search tool. The module closes with a quiz.